**The four OpenTelemetry environment variables of the Anthropic SDK**

These variables adjust the Anthropic SDK's OpenTelemetry tracing from the environment:

| Variable | Effect |
| --- | --- |
| `ANTHROPIC_OPEN_TELEMETRY=false` | Spans are turned off |
| `ANTHROPIC_OPEN_TELEMETRY_PROPAGATION=false` | Requests carry no trace context or baggage headers (the propagation option is not available in C#) |
| `ANTHROPIC_OPEN_TELEMETRY_TRACES_CONTENT_MODE=content` | Spans include prompts and responses |
| `ANTHROPIC_OPEN_TELEMETRY_TRACES_MAX_CONTENT_BYTES` | Sets each span's content limit |

They stop applying to a client that receives `open_telemetry` in code, because that option overrides all of them together.